Yusuf has written a module for the Anthropic TypeScript SDK that works only on Node, and now the rest of the SDK needs to use it. He is deciding whether the SDK's own code should load it or the application developer should supply it.

The anthropic-sdk-typescript repository's CLAUDE.md favors the second route. Node-only modules are best imported by the user and passed into the SDK, and SDK-internal code doesn't import them, statically or dynamically.

A fallback exists for the case where an internal reference can't be avoided. The reference goes through `src/internal/node.ts` with a lazy import, and the module is shimmed in the package.json `browser` field. The shim is a file named `<name>.browser.ts` that has the same exports as the real module, and those exports throw when they're used.